**Required arguments of `anthropic_beta_vault_credential`**

The `anthropic_beta_vault_credential` data source, part of the Anthropic Terraform provider (public beta), reads a credential stored in a vault and has two required arguments. Both are of type String. `credential_id` is the unique identifier of the credential to retrieve, and `vault_id` is the identifier of the vault that contains the credential.

```hcl
data "anthropic_beta_vault_credential" "example" {
  credential_id = var.credential_id
  vault_id      = var.vault_id
}
```